**Total latency and total cost of a tool loop**

For a question answered through the Claude Python SDK's tool runner, latency and cost come from different places in the OpenTelemetry trace (beta). End-to-end latency is the duration of the one span wrapping the loop. Cost comes from adding up the children, because that wrapping span records no usage. In a weather question to `claude-sonnet-5-5`, the two child requests reported 397 and 484 input tokens and 52 and 31 output tokens, under a 1.94s parent. The parent is the INTERNAL span with `gen_ai.operation.name=invoke_agent`, named `anthropic.messages.tool_runner`.